Several of Olga's Claude Code plugins stopped working one morning. All of them came from a catalog called `official-claude-plugins` that she had added from a forum link, and she wants to know what happened.

In Claude Code v2.1.282 or later, two commands name the cause: `claude plugin list` and `/plugin`. When a registered plugin marketplace stops loading because its name imitates an official one, both report `Claude Code refuses the marketplace name "<name>"`. For Olga the message reads:

```text
Claude Code refuses the marketplace name "official-claude-plugins"
```

The message tells her to remove the marketplace. Removal does more than clear a list entry: it also uninstalls the marketplace's plugins and deletes their data, options, and secrets where it can. Olga notes the plugin options she cares about before she removes it.